**Alert specification: recognizing encryption key failures in Plugins API traffic**

This specification is for teams that log their calls to the Claude Enterprise Plugins API and whose organization uses a customer-managed encryption key. The goal is to page the key's owners, and not plugin authors, when the key is unavailable.

**Primary signal.** Status `400` with `cmek_key_disabled` or `cmek_key_network_blocked`. Expect it from four sources: plugin creates, version creates, served-version changes, and archive downloads. A delete in the library marketplace can add `400 cmek_key_disabled`.

**Secondary signal.** Status `503`. Every request the outage touches, including reads and lists, can return it. It is ambiguous alone: `registration_pending`, where uploaded files were stored but the skills are not yet available to members, is also a `503`.

This Python classifier receives the status and error code that the logger has already extracted:

```python
KEY_CODES = {"cmek_key_disabled", "cmek_key_network_blocked"}

def route_alert(status, error_code):
    if status == 400 and error_code in KEY_CODES:
        return "page-key-owners"
    if status == 503 and error_code != "registration_pending":
        return "check-key-state"
    return "default-queue"
```

**Poor health probe.** A bare success check on a version lookup misses the outage. That read normally succeeds, with its encrypted fields `null`, while downloading the same version's archive for review fails with `400`.

**Impact line for the page.** "Publishing pipelines cannot upload plugins or versions, and reviewers cannot fetch files."

**Resolution.** Close the alert when the key is restored, which unblocks publishing and the other refused requests.